In Claude Managed Agents (beta), `github_repository` is a session resource type. When a session lists a resource of this type, the platform clones the given GitHub repository into the session container during initialization. The clone is finished before the agent begins execution, so the files are already present on the agent's first step. From there the agent can read and edit the code, and it can commit and push by running `git` through the `bash` tool.